**University IT here. Do public and private universities fill out the vendor-link application to Anthropic the same way?**

They share some requirements and differ on others. In the Verification Portal application from a vendor's link, used to request zero data retention or Enterprise Frontier Safeguards (in beta) on Claude requests through that vendor, both kinds of university supply an accreditation ID, and both can leave out the registration number.

For a private university, the registration number is the only item it can skip. A public university must additionally provide a government web page that names it, and it can also skip the finance figure and the majority owner.